Clinic Intake and Case Memo Scaffold are two agents in the `legal-clinic` plugin of Anthropic's Claude for Legal repository. Clinic Intake runs a structured client intake, spots issues across practice areas and flags conflicts. Case Memo Scaffold produces a case analysis memo scaffolded on IRAC, the issue, rule, analysis and conclusion structure used in legal writing, and flags research gaps. They run with these commands:

```
/legal-clinic:client-intake
/legal-clinic:memo
```

Both produce drafts for attorney review, not legal conclusions.